`allowedPluginMarketplaces` changed for third-party (3P) deployments in Claude Desktop v19.9903.0 (2026-12-10). Automatic entries on the organization's own server, and those for four of Anthropic's marketplaces, began installing without a commit SHA and following the newest version. To keep one of them off, an administrator had to set `installationPreference` to `available` before computers updated.